**Taking Claude Managed Agents sandboxes off a Kubernetes cluster**

To shut down Claude Managed Agents sandboxes without leaving any running unconfined, first scale the dispatcher to zero so that it creates no new ones. Next delete the warm pool and all sandbox claims, plus all sandboxes on `gke`:

```sh
kubectl -n cma scale deployment cma-dispatcher --replicas=0
kubectl -n cma delete sandboxwarmpool cma-sandbox
kubectl -n cma delete sandboxclaims --all
kubectl -n cma delete sandboxes --all          # gke only
```

Repeat `kubectl -n cma get sandboxes,pods,pvc` while garbage collection runs, until the output is `No resources found in cma namespace.` Only then uninstall the `cma-sandboxes` release, which takes the network policies, and drop the namespace:

```sh
helm uninstall cma --namespace cma
kubectl delete namespace cma
```